**With auto-resume on, I got a response whose `content` was empty. Another time the call just errored halfway. What am I supposed to do with these?**

These are two separate cases of SDK automatic resuming in the Resumable Messages beta on the Claude API (header `resumption-2026-10-08`).

In the first, the turn reached your limit or had no resumption token, so the SDK handed you the turn as it stood. A block that Claude hadn't finished is placed in `incomplete_content`, and `content` can be empty. Your code should allow for that and look in `incomplete_content` for the unfinished block.

In the second, one of the resuming requests failed. The call returns that request's error and gives you no token, so start the turn again.